Client components drawn between y 30 and 80 and Server components between y 130 and 180 illustrate how an SVG architecture map can show layers as horizontal bands, spaced consistently down the canvas. On such a map, toggling a layer changes which nodes are visible, while connections are toggled separately by their type. Both the banding and the two kinds of filtering are specified in the code map template, one of the playground skill's templates in Anthropic's Playground plugin.